Teams that reach Claude through Claude Platform on AWS, Claude Models on Google Cloud (Anthropic managed), Microsoft Foundry (hosted on Anthropic) or the Claude API itself can all give Claude a sandbox for commands and files. The feature that does so is the code execution tool, and it is stable on each of those four. Anyone working with Claude Mythos Preview should note the two places where that model has code execution support: Microsoft Foundry and the Claude API.